Guides that once drew steady readers to a personal-finance site have been slipping. Daniel, who plans the writers' schedule, cannot rewrite all of them. He needs to know which to update, which to keep as they are, and which need a closer look before anyone touches them.

That three-way sort matches `sc-content-decay-portfolio`, one of the skills in the Search Console Skills plugin that Automations.app lists in the Claude marketplace. According to the listing, it builds a refresh, maintain or investigate queue for previously strong content. It draws on two inputs: longitudinal Search Console evidence, meaning data viewed over time, and editorial context. The skill's stated subject is content that used to perform well, which describes Daniel's older guides, and its result is a queue organized around those three treatments.